**Q: Getting a 400 "Invalid `signature` in `thinking` block" from Claude Sonnet 5.5 after my storage layer round-trips the history. How strict is this check?**

It is exact. Each thinking block from the Claude API carries a cryptographic `signature` over the full, unsummarized reasoning, and the block must go back byte-for-byte, signature included. A block whose signature doesn't verify is rejected.

A Claude Cookbook test on Claude Sonnet 5.5 with the Python SDK altered only the last four characters:

```python
block_dict["signature"] = block_dict["signature"][:-4] + "AAAA"
```

Here `block_dict` is a thinking block converted with `block.model_dump()`. Replaying it returned a 400 `invalid_request_error` with the message "messages.1.content.0: Invalid `signature` in `thinking` block". Check whether your storage changes the blocks, and replay the assistant turn exactly as you received it.